A reviewer is approving network rules for an agent. One rule names only the shell, and she asks whether programs the shell launches can use the same destinations.

In NVIDIA OpenShell network policies, they can. A rule's `binaries` list names the programs allowed to use the rule's endpoints, and a process missing from that list still gets access if any of its ancestors is on it. The openshell-policy project in Anthropic's claude-quickstarts repository found this held on OpenShell 0.0.116 and on 0.1.2, and its ISSUES.md classes the behavior as not an issue. With only `/usr/bin/bash` listed, for example, curl started as a child of bash was allowed. What it changes is how rules are written: listing a shell or an interpreter covers everything it starts, so the reviewer should read such a rule as granting access to all of those programs.